**Incident review: source links vanished after a switch to streaming**

*Summary.* A policy-lookup app written in Python calls the Claude API's Messages API with citations enabled. After the team moved to streaming responses, answers appeared normally but showed no source links.

*First cause.* The handler assumed that every `content_block_delta` event held text and discarded the ones that did not. Text and citations share that event type. An example cited stream goes from `message_start` to `content_block_start`, then delivers a `text_delta` and a `citations_delta` in two `content_block_delta` events, and closes with `content_block_stop` and `message_stop`.

*Second cause.* The first patch read `delta["citations"]` and failed. Within `delta`, the object is stored under the singular key `citation`, with fields such as `type`, `cited_text` and `document_index`. The content block it belongs to is given by the event's `index`.

*Third cause.* The link builder always read `start_char_index`, which PDF citations do not use. Location fields vary with the citation's `type`.

*Fix.* The handler below works on the parsed JSON data of each event.

```python
FIELDS = {
    "char_location": ("start_char_index", "end_char_index"),
    "page_location": ("start_page_number", "end_page_number"),
    "content_block_location": ("start_block_index", "end_block_index"),
}

def on_delta(event, blocks):
    block = blocks.setdefault(event["index"], {"text": "", "citations": []})
    delta = event["delta"]
    if delta["type"] == "text_delta":
        block["text"] += delta["text"]
    elif delta["type"] == "citations_delta":
        block["citations"].append(delta["citation"])

def span(citation):
    start, end = FIELDS[citation["type"]]
    return citation[start], citation[end]
```

*Follow-up.* The team added recorded streams for plain text, PDF and custom content documents to its test suite, so that all three pairs of location fields are exercised, each with its exclusive end value.